`async_tools` is the request field that configures async tools when you create a session in Claude Managed Agents. Managed Agents is in beta and uses the beta header `managed-agents-2026-04-01`. The spelling of the field follows each SDK's naming style: the Java and PHP SDKs call it `asyncTools`, while the C# and Go SDKs call it `AsyncTools`. All three spellings refer to the same session-creation setting.